**Added the bash tool, and its calls never run**

A Python integration handles desktop control well with the Claude API's computer use toolset (`computer_toolset_20260801`). Then the developer adds the bash tool to `tools`, and its calls produce no results. The processing loop was written for a single toolset, so it skips any `tool_use` block that lacks `toolset_name == "computer"`. Declaring another tool means writing a route for it:

```python
for block in response.content:
    if block.type != "tool_use":
        continue
    if block.toolset_name != "computer":
        # route calls to other declared tools here
        continue
    # run the computer action
```